An allowance of 6.25x what the Pro plan provides per session belongs to the Premium seat on the Claude Team plan, while 1.25x the Pro per-session allowance belongs to the Standard seat. Neither seat is unlimited. Whichever one a member holds, a weekly usage limit also applies, and it covers usage across all models.